# How to run the MCP Inspector CLI against an OAuth server in CI

A CI job usually has no terminal and nobody to click through a consent screen. The MCP Inspector CLI accounts for this, and these steps make the intent explicit.

**1. Know the default behavior.** Interactive OAuth starts only when stdin or stderr is a TTY, or when `MCP_AUTO_OPEN_ENABLED=true` is set. A normal CI job meets neither condition, so the CLI fails fast with `auth_required`. It does not sit for up to fifteen minutes waiting on a callback that nobody will complete. A local test with `2>&1 | tee` does not reproduce CI, since stdin remains a TTY and interactive OAuth still works.

**2. Check what the machine has stored.** The Inspector's web, CLI and TUI clients share stored OAuth state. To see it, run:

```bash
mcp-inspector --cli --list-stored-auth
```

The command prints `{ oauthStatePath, storedServerUrls }` and exits, making no connection. Confirm that the state path is the one you expect and that your server is among the stored URLs.

**3. Make the call with `--stored-auth-only`.**

```bash
mcp-inspector --cli "$URL" --transport http --stored-auth-only --method tools/list
```

With this flag the CLI uses a token from the shared store when one is there and fails immediately when none is. It never opens a browser and never begins interactive OAuth. It also never begins step-up, which is the re-authorization that the Inspector otherwise performs when a request needs scopes that the current token lacks. A job whose calls need extra scopes should therefore start from a stored token that already carries them.